# Replaying the Assistant Turn in a Tool Loop with Extended Thinking

Extended thinking lets Claude reason before it answers, and on the Claude API that reasoning comes back as `thinking` content blocks. With tools defined, one assistant turn from Claude Sonnet 5.5 can hold several kinds of block: `thinking`, `redacted_thinking`, `text` and `tool_use`. The application runs the requested tool and then sends a follow-up request carrying a `tool_result`.

That follow-up request has to contain the preceding assistant turn exactly as it arrived. All four block types go back with their content untouched and in the order the API returned them. In the Python SDK, the response's own content list can be reused directly:

```python
messages = [
    {"role": "user", "content": question},
    {"role": "assistant", "content": response.content},
    {"role": "user", "content": [{
        "type": "tool_result",
        "tool_use_id": tool_block.id,
        "content": json.dumps(tool_result),
    }]},
]
```

Here `question` is the original prompt, `response` is Claude's first reply, `tool_block` is its `tool_use` block, and `tool_result` is the tool's output.

## Why exactness matters

Every thinking block has a `signature`, a cryptographic value computed over the full, unsummarized reasoning. With `"display": "summarized"` the visible text is only a summary, but the signature still covers the complete reasoning. The API verifies it on replay and answers with a 400 error when verification fails, so the block and its signature must travel back together, unmodified.

## Blocks that a person cannot read

A `redacted_thinking` block holds content that is not human readable. It still belongs in the conversation history, just as an ordinary `thinking` block does. Code that rebuilds an assistant turn must handle both types.